Renaming the `AnthropicVerification` role in AWS would be a departure from what Anthropic's verification looks for, and so would running the commands in an account other than the one you identified. The check expects one specific setup in one specific account. For that reason, the verification access setup shown in the Verification Portal must be run unmodified, in the cloud account whose ID went into the link form.